**Q: If the settings I send while setting up a Slack channel for Claude Tag get rejected, the whole thing rolls back and the channel isn't set up. Have I got that right?**

That's mistaken. When a request to the beta Claude Tag API has set a Slack channel up and its `settings` is then refused, the API returns HTTP 400 with the error code `slack_channel_set_up_settings_refused`, and the setup is not undone. The channel stays set up, with every setting unset.

The error's details are a `BetaSlackChannelSetUpSettingsRefusedErrorDetails` object. It includes `slack_channel_id`, the identifier of the channel that the request set up, which starts with `slch_`. Treat this error as a sign that the channel exists in Claude Tag without any of the settings you sent.